**Telling users apart without a Claude account**

When there is no Claude account to identify a person, conversations still need a per-user key. A one-way hash of the person's directory object ID fills that role, taken from the Microsoft Entra ID sign-in that Office already holds. It reveals nothing about the user in readable form, stays constant across the user's devices, and travels in usage events. Claude for M365 uses this hashed identity in third-party platform deployments. Where users do sign in with a Claude account, as in deployments managed from the Enterprise Admin Console, the account itself keys their chat history.